**Decision Guide: Getting a Long Output from the Claude API**

The right approach to a response that may outgrow `max_tokens`, the per-request cap on output tokens, depends on the model.

**You use Claude Opus 5.5, Claude Sonnet 5.5, Claude Fable 5.1 or Claude Haiku 5.5.** Start by raising `max_tokens`. These current models allow values up to 128K output tokens, so most long documents fit in one call. When a response is cut off anyway, add a fresh user turn, for example "Continue exactly where you left off." Do not use assistant prefill with these models; a request ending in an assistant message gets a 400.

**You use the legacy Claude Haiku 4.5 (`claude-haiku-4-5`).** Assistant prefill is available. It means returning the truncated response as the final assistant message so that Claude keeps writing from there. The Claude Cookbook notebook "Sampling responses from Claude beyond the max tokens limit" (May 8, 2024) demonstrated it with `max_tokens=4096`, and it uses Claude Haiku 4.5 precisely because no current model accepts this continuation.

**Cost matters to you.** Prefill continuation requires a second request that repeats the original prompt, so the prompt's input tokens are charged twice.

| Situation | Approach |
|---|---|
| Current model, long output expected | One request with a larger `max_tokens` |
| Current model, output still truncated | New user turn asking Claude to continue |
| Claude Haiku 4.5, output truncated | Assistant prefill with the partial text |